**Are Claude's token-saving agent features all the same thing?**

*I keep seeing tool search, context editing and programmatic tool calling mentioned for Claude agents. Don't they all just trim old history?*

No. All three make an agent's requests to Claude smaller, but each one removes a different part of what Claude reads:

- **Tool search** cuts tool definitions, the text that tells Claude what each tool does.
- **Context editing**, which is in beta, cuts tool results that Claude no longer needs.
- **Programmatic tool calling** cuts tool results that Claude never needed to read in the first place.

Only context editing deals with old history. An agent with 60 tools and an agent that piles up log files have different problems, and a different feature solves each one.